**Where MCPB file integrity is checked**

Integrity checking for an MCPB artifact, a file hosted on a GitHub or GitLab release, happens on the client side: MCP clients validate the published hash before they install the file. The MCP Registry (in preview) performs no such check, although downstream registries may implement their own. An author should therefore not read a successful registry listing as confirmation of the hash. The value in question is the required `fileSha256` property in `server.json`.